Handoff notes at a music school read only "the key is called lessons-key." The developer who runs the school's Claude-based lesson scheduler has to enter that key in the Claude Console, and a short name like that isn't what the form asks for.

Adding a Google Cloud KMS key for customer-managed encryption keys (CMEK), the feature that lets Anthropic use a key the customer created, requires the key's full resource name:

```text
projects/<your-project-id>/locations/<region>/keyRings/<your-keyring-name>/cryptoKeys/<your-key-name>
```

In the Google Cloud console, the key ring details page offers **Copy resource name** in the key's **Actions** menu. The gcloud CLI prints the same value:

```bash
gcloud kms keys describe <your-key-name> \
  --project=<your-project-id> \
  --location=<region> \
  --keyring=<your-keyring-name> \
  --format="value(name)"
```

On Claude Platform, the developer pastes the result into **Key resource name** in the **Add key** dialog and clicks **Add**.